`agent.thread_context_compacted` is the event type that Claude Managed Agents uses to announce compaction, meaning that the conversation history was summarized so it fits the context. The event includes `pre_compaction_tokens`, which tells a client how much was squeezed. An example showing just the event's identifying fields:

```json
{
  "id": "sevt_abc123",
  "processed_at": "2026-03-24T14:05:15.787Z",
  "type": "agent.thread_context_compacted"
}
```